A DevOps engineer has tuned the short list of hosts that sandboxed shell commands may contact in Claude Code. She wants Claude to look up web pages without asking each time, and she wants that list left exactly as it is.

The bare `WebFetch` allow rule, the tool name with no `domain:` part, fits. In `settings.json`:

```json
{
  "permissions": {
    "allow": ["WebFetch"]
  }
}
```

Claude now fetches pages without a prompt. If she asks it to run a sandboxed `curl` against a host outside the sandbox allowlist, Claude Code still prompts for that host, since the bare rule didn't add it to the allowlist.

Auto mode, in which a classifier reviews actions in place of the user, differs: there Claude names the host in the command's per-command allowed domains for the classifier to review.